**Sorting four accounts into done and not done**

For a handover note, an engineer at a solar-panel installer must list which of the company's four cloud accounts are connected to Anthropic. None of them reads **Linked** on the **Linked accounts** page of the Verification Portal, so her draft marks all four as unfinished.

The draft is half wrong, because the four other statuses split into two pairs:

| Status | Linked? |
| --- | --- |
| **Waiting for verification** | Not yet |
| **Verification failed** | Not yet |
| **In progress** | Yes |
| **Taking longer than expected** | Yes |

The two statuses that mention verification mean that the link doesn't exist yet. The other two describe what follows linking: with **In progress**, Anthropic is still sharing the organization's existing user profiles with the account, and with **Taking longer than expected**, that sharing has stalled.